A developer on a dog-agility scoring site is writing the acceptance checklist for a new login option. So far her only criterion reads "browser comes back to our page," which seems too weak to sign off on.

For Sign in with Claude, currently a beta service, two observations confirm a working test. The first is visual: Claude's approval page, where the person agrees to the sign-in, should show the app's name as entered in the Claude Console. The second is in the data: the token response should contain an `id_token`.

The test has to be run as a test user, since a new OAuth app starts in testing and admits no one else. Whoever created the app is already a test user, and others can be added under **Test users** on the **Settings** tab.